`/brief daily`, a mode of the `/brief` skill in Anthropic's legal plugin (anthropics/knowledge-work-plugins), draws on two business systems when they are connected. From the CLM, the contract lifecycle management system, Claude gathers contracts awaiting review or signature, expiration dates approaching in the next 30 days, and newly executed agreements. From the CRM, the customer relationship management system, it gathers deals moving to stages that require legal involvement and new opportunities flagged for legal review.